`inspect_zapier_actions` is a tool on Zapier's MCP server that inspects the currently enabled apps and actions and resolves an action's exact schema before it is executed. The Zapier reference of the build-connector skill, in Anthropic's Small Business plugin, says to call it before every execute call. It also says never to guess action names, because they aren't intuitive and guessed names will fail.